**Question:** Local sessions reach our gateway fine, but SSH sessions can't. I thought Claude Desktop tunnels model traffic through my laptop and reuses its proxy and certificates?

**Answer:** It doesn't. In an SSH remote session in Claude Desktop on third-party (3P), version 1.40609.0 or later, the Claude Code engine on the host sends the model requests. The host therefore needs its own network route to the inference endpoint and must trust the endpoint's certificate. Claude Desktop passes the endpoint address to the remote engine, but not your device's proxy settings, its CA certificates, or the `AWS_*` and `GOOGLE_*` variables in your shell. A gateway at `localhost` on your device is refused for remote sessions.